Claude on Google Cloud, Anthropic's offering for running Claude models on Google Cloud, is presented as a way to deploy powerful agents in production. Anthropic credits three ingredients: Claude's frontier performance, support for MCP (the Model Context Protocol), and Google Cloud's comprehensive platform. The claim appears on the offering's page under the heading "Build intelligent agents" and refers to Claude generally, without naming a model version.